An internal support chatbot at a logistics company has piled up months of conversations. Mateo, who maintains it, fetches the whole history every time the picker opens and then slices the Python list by hand to show twenty rows.

The Claude Agent SDK for Python does that slicing for him. `list_sessions()`, available from `claude-agent-sdk` v0.1.51, takes `limit` for the page size and `offset` for the starting position. Results are sorted newest first, so the opening page holds the most recent sessions. The usual design for a session picker is to load that first page up front and request further pages as the user scrolls down.

```python
from claude_agent_sdk import list_sessions

DEMO_DIR = "/path/to/project"  # same cwd as the query() calls
page_1 = list_sessions(directory=DEMO_DIR, limit=20, offset=0)
page_2 = list_sessions(directory=DEMO_DIR, limit=20, offset=20)
```

Listing reads files on disk, spawns no subprocess and makes no API call.